# Briefing: questions a platform team asks about the Pitch Agent template

This briefing covers the Pitch Agent managed-agent template in anthropics/financial-services, an Anthropic repository on GitHub. The template builds pitch decks by dividing work among leaf workers, each with a fixed set of tools and connectors.

**What has to be configured before deployment?**
Three variables must be exported: `ANTHROPIC_API_KEY`, `CAPIQ_MCP_URL` and `DALOOPA_MCP_URL`. With those set, the team runs the following command from the template's directory.

```bash
../../scripts/deploy-managed-agent.sh pitch-agent
```

**Where are the steering events defined?**
Steering events, the messages that direct the agent, are given in `steering-examples.json`.

**Is the split among workers mainly a defence against untrusted input?**
According to the template's README, that is the lesser motive. The data arrives from the CapIQ and Daloopa MCPs, so the README describes a task-decomposition split that is "more about parallelism and artifact isolation."

**Which worker is allowed to write?**
The Write-holder is `deck-writer`. Its tools are `Read`, `Write` and `Edit`, and it has no connectors, so it has neither the CapIQ nor the Daloopa connector.

**How is the model rebuilt when the thesis changes?**
The orchestrator emits a `handoff_request` for `model-builder`. Either `scripts/orchestrate.py` or the deployer's own workflow engine then routes that request as a new steering event.

**Where can a team see how handoffs are checked?**
The script `scripts/orchestrate.py` demonstrates the pattern, which combines an allowlist with payload validation.